The outgoing model and the incoming model are both identified when a Claude API response changes hands under server-side fallback, a beta (header `server-side-fallback-2026-07-01`) in which a refused request is retried on a second model. Each ID is nested one level down, under a `model` key. The outgoing one, `claude-opus-5-5` for example, is `from.model` in the `fallback` block, and the incoming one is `to.model`. The Python SDK reaches the latter from a `content_block_start` event:

```python
block = event.content_block
if block.type == "fallback":
    model = block.to.model
```